A communications officer at a university is tidying the news pages kept in Sanity. He needs to look up one announcement, search for related ones, put the finished pieces live, throw away abandoned drafts and start a new version of a notice. He asks whether Claude can reach each of those steps.

The Sanity connector, listed in the Claude marketplace, includes five document tools whose names line up with them:

```
get_document
query_documents
publish_documents
discard_drafts
create_version
```

Looking up the announcement corresponds to get_document, and the wider search to query_documents. Putting pieces live matches publish_documents, clearing out abandoned work matches discard_drafts, and the new version matches create_version. The five belong to the connector's 24 tools, and they sit beside separate tools for creating and patching documents from JSON or Markdown.